A reporting script for a publishing house wraps every HTTP call in a loop that tries five times. One call to the Compliance API on Claude Platform comes back with status 400 on all five attempts, and the developer is considering raising the count to ten.

More attempts will not help. A 400 Bad Request from the Compliance API says that the request was syntactically valid but could not be accepted: the server turned down a parameter or a header, or the Compliance API is not enabled for the organization.

The script should stop on a 400 and surface `error.message`, which names the cause. The developer then corrects the request or enables the API, and sends it again. One case differs: a 400 whose `error.details.error_code` is `transcript_page_read_limit_exceeded` can occur with entirely valid parameters, and that same request should not be resent.